**Migration check for pipelines that never used thinking**

A pipeline sized for response text alone on Claude Sonnet 4.6 faces a new claim on its output budget after moving to Claude Sonnet 5, where requests with no `thinking` field run with adaptive thinking. Thinking and the visible answer both count toward one hard cap, `max_tokens`, so its value needs a fresh look. A suggested experiment for such pipelines is to leave thinking on and lower the effort level.